**Before, after, and ahead: Stairwell's use of Claude in sequence**

Anthropic's case study of Stairwell, a cybersecurity company, gives no calendar dates, but its account falls into four stages. The quotations come from Ben Smith, Stairwell's VP of Engineering.

**The threat changes.** Common malware, which traditional security tools detect easily, gives way to a new breed of threat in which attackers build custom attacks for specific companies. "If you're a bank, it's worth an attacker's time to make special malware just for you," Smith said.

**Before Claude.** Interpreting complex security information traditionally required years of specialized experience. Stairwell produced a list of results that, according to Smith, only a security expert with 20 years of experience could understand. Anyone else needed training and time to digest it.

**With Claude.** The case study, which names no model version, says that Claude helps summarize technical security data into clear insights that any security professional can understand and act on. Smith described the purpose this way: "It's not about saving time but making the tool accessible to a wider audience."

**Looking ahead, as of the case study.** Smith predicted, "The number of attacks is only going to go up and our defenses have to get faster, automated, and better." Stairwell planned to expand Claude's capabilities across its platform. Its stated aim, through its partnership with Anthropic, was a future in which advanced threat detection is not limited to seasoned experts and is accessible to all security professionals working to protect critical systems.